**The single-cell reference for DestVI**

DestVI's single-cell reference has two requirements in the scvi-tools skill of Anthropic's bio-research plugin: raw counts and cell type annotations. DestVI uses this reference to estimate cell type proportions at each spatial spot. The skill loads the file with scanpy's `sc.read_h5ad`, summarizes the annotations held in `obs['cell_type']`, and copies the counts into `layers["counts"]`.

```python
adata_sc = sc.read_h5ad("reference_scrna.h5ad")

print(f"Reference cells: {adata_sc.n_obs}")
print(f"Cell types: {adata_sc.obs['cell_type'].nunique()}")
print(adata_sc.obs['cell_type'].value_counts())

adata_sc.layers["counts"] = adata_sc.X.copy()
```